"The hostname looks right, so why is nothing getting through?" A developer at a publishing firm has pointed an MCP server URL at his company's new private-network connection to Anthropic, and the traffic is being turned away.

He has two conditions to check on the Anthropic MCP tunnel, which is the link that lets Anthropic reach MCP servers inside a private network. The first is routing: an MCP server URL goes through the tunnel when its host is a subdomain of the tunnel's `domain`, the hostname Anthropic assigned. He can read that value from the `anthropic_beta_tunnel` data source in the Anthropic Terraform provider. The second is the certificate. A tunnel refuses MCP traffic until it has one, and the provider names it `anthropic_beta_tunnel_certificate`. A URL with the correct subdomain is therefore still refused if the tunnel has no certificate yet.